Setting up a brand-new organization on the Claude Team plan takes four steps: visit the login page, enter a work email address, follow the onboarding prompts, and choose Team as the plan. The login page is at claude.ai/login. This route creates a new Team organization, as opposed to upgrading an individual Claude account that already exists on that email.